An analytics startup added a spreadsheet-building package to its Claude-powered chat product, and two complaints arrived. Users who merely mention a spreadsheet while talking through their numbers get the full build routine. And when the package was tried alone in a clean setup, it pointed to a template file that wasn't in its folder.

The package is an Agent Skill, a directory with a `SKILL.md` file, and each complaint matches an evaluation dimension that should be checked before deployment.

Triggering accuracy asks whether the Skill activates for the right queries and stays inactive for unrelated ones. Firing on every spreadsheet mention, even when the user only wants to discuss data, fails it.

Isolation behavior asks whether the Skill works correctly on its own. Referencing files that don't exist in its directory fails it. The team should gate approval on both checks.